Olena, a student building a study group organizer, has received an authorization code from Zoom's sign-in flow. She needs to trade it for a token her app can use.

The Authorization Patterns reference in the Zoom plugin for Claude shows this exchange in its example `handleOAuthCallback(code)` function, written with axios:

```javascript
const response = await axios.post('https://zoom.us/oauth/token', null, {
  params: {
    grant_type: 'authorization_code',
    code: code,
    redirect_uri: REDIRECT_URI
  },
  auth: {
    username: CLIENT_ID,
    password: CLIENT_SECRET
  }
});
```

The request is a POST to `https://zoom.us/oauth/token` with a `null` body. Three values travel as params: `grant_type` set to `'authorization_code'`, the `code` itself, and `redirect_uri`. The app's credentials go in `auth`, with the client ID as the username and the client secret as the password. The response to this call is also where the token's scopes, its named permissions, arrive, so Olena keeps them.